A legal-drafting tool's security team has a new alert for unapproved people editing security sign-offs in its Claude organization. It has never fired, and the team wants proof that it works. The rule, in pseudocode, where `allowed_user_ids` is the team's own list:

```sql
type == "org_security_control_attestation_updated"
AND actor.type != "system_actor"
AND NOT (actor.type == "user_actor" AND actor.user_id IN allowed_user_ids)
```

To test this Security posture allowlist rule, the team picks someone who can attest but is not on the list. That person attests to a control that has no attestation and whose result no one relies on, then clears it. The choice of control matters because the attestation can change the control's result until it is cleared. Both activities can take a while to reach the Compliance API Activity Feed, so the alert may lag.